**Q: New to this, so bear with me. If our admin configures Claude Code in the Enterprise Admin Console, how do those choices actually reach my machine?**

They reach you through sign-in. Once an admin has turned sign-in on, you sign in to your organization from Claude Code, either in the terminal or in VS Code. Claude Code then takes the settings from the Enterprise Admin Console and applies them as managed settings. One exception applies: on a computer that already has any Claude Code managed setting, Claude Code ignores the console unless those settings name your organization. Anthropic announced this console support in beta on November 20, 2026.